Two complaints reach the platform engineer of a ferry-timetable app after Claude Enterprise access is tied to company networks. A tester's phone is refused on mobile data. In the office, work across apps in the Office add-ins fails while ordinary chat is fine.

Both fit how the Claude Enterprise IP allowlist (beta) works, since it admits users only from listed IP ranges. Phones on mobile data, home Wi-Fi, and laptops off the VPN stay blocked until they connect through a listed network.

The office failure suggests checking the proxy. Claude in Chrome, Cowork, Remote Tools, and work across apps in the Office add-ins connect through `bridge.claudeusercontent.com`. When a proxy routes that host out through a different address from `claude.ai` and `api.anthropic.com`, the extra address must be on the allowlist too.